If a program can't read activity events for its Claude Console organization, two causes are worth checking. It may be using a token with the `org:admin` scope, and tokens don't read these events. Or it may hold a key that predates the enabling of the Compliance API, in which case the remedy is a newly created replacement. What works is a Console Admin API key created after the Compliance API was enabled, which reads the Compliance API's Activity Feed.